The `fallback_credit` object inside a retry's `usage` reports the outcome of fallback credit, a Claude Messages API beta (`fallback-credit-2026-07-01`) that makes it cheaper to retry a refused request on another model. Its `status.type` reads `redeemed` when the refusal's token was honored. At that point the credited tokens are no longer counted in `cache_creation_input_tokens` and show up in `cache_read_input_tokens` instead, as in this retry response:

```json
{
  "usage": {
    "input_tokens": 32,
    "cache_creation_input_tokens": 0,
    "cache_read_input_tokens": 100000,
    "output_tokens": 264,
    "fallback_credit": { "status": { "type": "redeemed" } }
  }
}
```